`message_delta` arrives just before `message_stop` in a streamed Claude Messages API response, and when the web search tool is enabled it carries the closing `usage` object. Anthropic's example, in which Claude Opus 5.6 (`claude-opus-5-6`) was asked about New York City weather, ended with this object:

```json
{"input_tokens":10682,"cache_creation_input_tokens":0,"cache_read_input_tokens":0,"output_tokens":510,"server_tool_use":{"web_search_requests":1}}
```

Both cache counters were 0. The nested field `web_search_requests` counts the searches that were made, and its value of 1 shows that a single search took place.